**How to route the commerce-agents repository through an in-house gateway**

An in-house gateway is a service of your own that sits between the agent and the API. In Anthropic's `commerce-agents` repository, the Agent SDK path and the Managed Agents path find the gateway through different variables.

1. **Point the Agent SDK runtimes at it.** Set `ANTHROPIC_BASE_URL` to the gateway's address and authenticate with either `ANTHROPIC_AUTH_TOKEN` or `ANTHROPIC_API_KEY`. Keep first-party model ids. `ANTHROPIC_CUSTOM_HEADERS` is available as an optional variable.

2. **Use the other variable for Managed Agents.** The deploy script, `scripts/deploy_managed_agent.sh`, reads `ANTHROPIC_API_KEY` and posts to `ANTHROPIC_API_URL`, whose default is `https://api.anthropic.com`. The Messages API and Agent SDK paths are the ones that read `ANTHROPIC_BASE_URL`.

3. **Check which endpoints the gateway proxies.** For Managed Agents it must pass `/v1/skills`, which is multipart, and `/v1/agents`. The host application also needs `/v1/environments`, `/v1/sessions`, and the session event stream. The `anthropic-beta` headers have to arrive intact. A gateway that fronts `/v1/messages` alone does not serve this path.

4. **Run the script dry first.** A dry run is the default. The argument is the agent's directory:

```bash
# Dry run against a gateway (the default); add --live to deploy.
ANTHROPIC_API_URL=https://llm-gateway.internal.example \
  scripts/deploy_managed_agent.sh shopping-agent/managed-agents/shopping-agent
```

5. **Deploy.** Add `--live` to the command; without that flag the script does not deploy. The merchant agent follows the same steps, with `merchant-agent/managed-agents/` substituted for the shopping path.